With the Samsara MCP plugin connected to a Samsara account, Claude can look up four kinds of fleet records: vehicles, trailers, drivers and equipment. According to the plugin's Claude marketplace listing, these lookups include trips, utilization, engine data and fault codes. The answers are drawn from live Samsara data, so the user does not need to work from an export or a spreadsheet.